`ClosedCaptionControllerEventListener`, the listener class in the Zoom plugin's Windows Meeting SDK captions example, checks each SDK pointer it uses for null. Its two live transcription message handlers return early when `messageInfo` is null. The manual caption text `ccMsg`, the message content from `GetMessageContent()`, and the language pointers `spokenLanguage` and `transcriptLanguage` are each tested with an `if` before use.

```cpp
if (!messageInfo) return;
```

```cpp
if (transcriptLanguage) {
    std::wcout << L"  Target: " << transcriptLanguage->GetLanguageName() << std::endl;
}
```